Queued messages in one Claude Managed Agents (beta) session can be answered together. In this TypeScript example, where `openStream` opens the SSE connection and `sendMessage` posts a user message, a chat bridge forwards three rapid follow-ups. The agent processes them in order, and reading the stream shows a response to all three as a coherent turn.

```ts
const stream = await openStream(sessionId);
await sendMessage(sessionId, "Summarize the README");
await sendMessage(sessionId, "Actually also check the CONTRIBUTING guide");
await sendMessage(sessionId, "And compare the two");
```

The stream is opened first because it delivers only events that occur after it opens.